**Right now a cron job on my laptop pokes our Claude agent each morning. Does Anthropic offer anything hosted for that?**

It does. Claude Managed Agents has a beta feature called scheduled deployments. A scheduled deployment lets an agent start its own sessions autonomously on a recurring cron schedule, so its tasks get done on a predictable cadence without your laptop sending the trigger. A session here is one run of the agent.

You create and manage these deployments with the Deployments API, which is part of the Claude API. That same API lets you inspect a deployment's run history, so you can look back at the runs the schedule has started.